How many lookups should a study-abroad advisor allow? Its developer set a ceiling of two, which suits "When is this program's deadline?" but leaves comparisons of six universities half finished.

The ceiling is the `max_uses` parameter on Claude's web search tool in the Messages API, and it limits searches within a single turn. A query about one fact typically takes 1–3 searches. Research that compares options or covers several entities can take 10 or more. A search that fails still uses up one of the allowed slots, so a limit of two leaves little room.

The advisor can send a higher value on its comparison screen:

```json
{"type": "web_search_20250305", "name": "web_search", "max_uses": 12}
```

The deadline screen can keep a small value such as 3. Claude Managed Agents offers web search without `max_uses`.